**Revoking a vault credential ahead of a restore**

A vault credential that an agent must not use, even for a few minutes, has to be revoked before you restore a self-hosted Claude Managed Agents database. Revoke it at the service that issued it. Keeping sandboxes stopped is not enough protection, because unfinished turns can restart the moment the servers come up, and they bring their model calls and MCP calls with them.